Viktor saves output from his MCP test scripts to text files, and the files are cluttered with escape characters that were meant to be terminal colors. He has been stripping them afterwards with a regular expression.

Setting the `NO_COLOR` environment variable avoids them. Any non-empty value disables ANSI styling in the human-readable output of two tools: the MCP Inspector's CLI client and `mcpdo`, the separate experimental connection client that the same package installs.

```bash
export NO_COLOR=1
```

For `mcpdo`, the variable covers all `--format text` output and has the same effect as passing `--plain`. For the Inspector CLI (`mcp-inspector --cli`), it covers the sign-in prompt that the CLI writes to stderr. An empty value does not disable styling. The Inspector's web and TUI clients do not read `NO_COLOR`.